To check whether an Amazon Bedrock API key (bearer token) is allowed to call Claude in Amazon Bedrock, first find the IAM identity behind it. Look at the IAM user that owns it if the token is long-term, or at the identity that generated it if the token is short-term. Then review that identity's permissions. One grant is not sufficient for either token type: the identity needs `bedrock-mantle:CreateInference` together with `bedrock-mantle:CallWithBearerToken`.